**Q: I assumed the registry behind Claude's NPI Registry Connector holds only a sample of US providers. Is that right?**

No, that is not how the NPI Registry listing in the Claude marketplace describes it. According to that listing, the US National Provider Identifier (NPI) Registry contains information about all HIPAA-covered healthcare providers in the United States. Two limits are built into that wording: the providers are ones covered by HIPAA, and they are in the United States. Within those bounds, the listing's word is "all". The NPI Registry Connector is the piece that gives Claude access to this registry.